To test whether Claude Sonnet 5.5 keeps its reasoning across turns, the builder of a genealogy research helper planned to dig through old logs for a usable reasoning block and craft a control request by hand.

The `--self-test` run of `drop_block_probe.py` does both jobs. It tests preserved thinking, under which a `thinking` block's `signature` records the conversation that produced it and must still match when the transcript returns. Request one mints a fresh block from a one-turn conversation. Request two is the control: it replays that block honestly as turn two, with nothing altered, and the expected result is empty:

```text
input_transformations: []
```

A drop at this point means that something in the probe's path is editing the history, and measurement should stop. The empty array doesn't prove that the check is running. That evidence comes from request three, which edits the first user message and should report a drop.